Every tenth turn, a greenhouse-supplies purchasing agent gets a note from its harness saying "you have been working for a while." The developer wants something regular and precise. The elapsed-time clock that Anthropic measured with Claude Opus 5.5 on the Claude API does that job. The clock is the elapsed time in whole seconds:

```text
[elapsed 252s]
```

The developer's code adds a fresh clock before every request, including the first, at the end of the newest `user` message. Clocks from earlier turns stay where they were, so the prefix stored by prompt caching still matches on the next request. The system prompt doesn't change. Anthropic measured the clock together with a sentence in the task telling the agent that time matters, and it classes the technique as a tradeoff that exchanges cost for intelligence.